Paint estimates on a home-renovation site come from a TypeScript function with no Zod in the project. The developer assumes that declaring fields as numbers guarantees they arrive as numbers.

`betaTool`, from `@anthropic-ai/sdk/helpers/beta/json-schema` in the Anthropic TypeScript SDK, fits a Zod-free project using the beta tool runner. It takes `name`, `description`, a JSON Schema `inputSchema`, and `run`. The assumption is wrong, though: input that Claude generates is not validated at runtime, so checks go inside `run`.

```typescript
import { betaTool } from "@anthropic-ai/sdk/helpers/beta/json-schema";

const wallAreaTool = betaTool({
  name: "wall_area",
  description: "Compute wall area",
  inputSchema: {
    type: "object",
    properties: {
      width: { type: "number", description: "Width" },
      height: { type: "number", description: "Height" }
    },
    required: ["width", "height"]
  },
  run: async (input) => {
    if (typeof input.width !== "number" || typeof input.height !== "number") {
      return "Width and height must be numbers";
    }
    return String(input.width * input.height);
  }
});
```